**The smallest valid custom skill for Claude**

One folder holding one file is enough to make a custom skill. Supporting material can be added in `references/`, `assets/` or `scripts/` when the instructions need to direct Claude to it, but none of those three folders has to exist. The file that cannot be omitted is `SKILL.md`, and the folder must carry the same name as that file's `name` field.

```text
brand-guidelines/
└── SKILL.md
```

```markdown
---
name: brand-guidelines
description: Apply Acme Corp brand guidelines to presentations and documents, including official colors, fonts, and logo usage.
---
```